Changing a price or a stock count is work for the merchant agent's pricing and inventory flows, and fields such as a compliance note or a tax category are protected, meaning the guardrail holds them back. Both boundaries limit what a listing-content edit touches. They are stated among the bulk-fix instructions for Claude in catalog-listings, a skill in Anthropic's GitHub repository anthropics/commerce-agents.